**Streaming from Claude Sonnet 4.6 with thinking on, and the answer comes late. Quick win?**

Set `display` to `"omitted"` in the Messages API `thinking` field. The stream then carries no thinking text, so the answer starts sooner. No beta header is needed.

```json
{"thinking": {"type": "adaptive", "display": "omitted"}}
```

On Claude Sonnet 4.6 this has to be explicit, because its default display is `"summarized"`. Don't expect a cheaper request: `display` changes neither what Claude generates nor what you're billed. To cut cost as well, lower effort at `output_config.effort`, which scales down the whole response along with its thinking.